Splitting a long-horizon agentic job between two models became possible on the Claude API on April 9, 2026. The faster one, called the executor, produced most of the tokens at its own rates. The more intelligent one, called the advisor, supplied strategic guidance while generation was under way, which brought quality near that of the advisor working solo. This beta feature, enabled by sending the `advisor-tool-2026-03-01` header, was the advisor tool.